**Q: Before I turn on caching for our document Q&A bot, I'd like to know whether Claude's answers get worse when the document comes out of a cache. Is there any evidence?**

The Claude Cookbook tutorial "Prompt caching through the Claude API" (August 14, 2024) reported that answers kept the same level of quality after the initial cache setup. It ran a four-turn conversation on claude-sonnet-4-5 with Pride and Prejudice, roughly 187,000 tokens, in a system prompt marked with `cache_control`. Turn 1 wrote the cache. Turns 2 to 4 read the prompt from it while Claude answered questions about Mr. and Mrs. Bennet, Netherfield Park and the novel's main theme. The quality statement is the tutorial's observation about that one conversation.